Priya handles marketing for a chain of language schools that advertises on Google, on Bing and on Yahoo! JAPAN. She already uses Claude for copywriting and wonders whether she can check and adjust her search campaigns from the same place, and who stands behind any tool that would do it.

The Claude marketplace lists a plugin called Windsor.ai for Search Ads. It lets her report on and manage search ads in Google Ads, Microsoft Ads (also known as Bing Ads) and Yahoo! JAPAN Ads from Claude, working through Windsor.ai. Windsor.ai is the maker, and the listing sits under the Marketing and APIs categories. Its developer tier is "Verified," which means the plugin comes from a developer whose identity Anthropic has verified. She installs it with the listing's "Add to Claude" button.